**I'm building a chat UI on Claude Managed Agents and planned to show "Your turn" each time the session is `idle`. Good enough?**

It would be misleading some of the time, because `idle` covers several situations. Read the `stop_reason` attached to the status before choosing a label. An `idle` Claude Managed Agents session can be in any of these positions:

1. It is waiting for a `user.message` so that it can continue working.
2. It is blocked until your client sends a `user.custom_tool_result` or a `user.tool_confirmation`.
3. It is paused because the session's budget cap was reached.

"Your turn" suits the first case. The second calls for a tool result or a confirmation from your application, and the third means that the session stopped on budget, which a new chat message will not address.